**Q: Our Monday meeting needs two things: how campaigns are doing overall, and whether each platform got better or worse than last period. Which Windsor.ai for Social Ads commands fit?**

The plugin for Claude has a command for each. `/campaign-report` produces a campaign performance report across every connected paid social account, spanning Meta Ads, TikTok Ads, LinkedIn Ads, Pinterest Ads and Snapchat Ads. For the second need, `/compare-channels` compares spend, conversions, cost per conversion and ROAS (return on ad spend) by social ad platform, setting this period against the previous one. The first command is about campaigns, and the second breaks its four metrics down by platform.